**Look up one Safety Case by ID?**

*I have an `rvc_` ID from Anthropic's Safety Cases API. I don't want to list everything to find it.*

There's a dedicated endpoint, `GET /v1/compliance/review/cases/{case_id}`. Put the Safety Case's `id` in place of `{case_id}`:

```
GET /v1/compliance/review/cases/rvc_01Hq3Zt8KpWv5NcR2yLbXs7D
```

The endpoint belongs to the Safety Cases API, which is in beta within the Compliance API. Include the `anthropic-version` header, as on every request to this API. On Claude Platform, authenticate with a Console Admin API key that was created while the Safety Cases API was available to your organization; such a key gets the `read:compliance_review_cases` scope automatically, and that scope allows reading Safety Cases.